Bearer token authentication (`inferenceBedrockBearerToken`) in Claude Desktop on 3P with Amazon Bedrock uses a long-lived shared key distributed in the managed profile. On first launch the app shows a welcome screen, and the user clicks its button to continue. Users never re-authenticate until the administrator rotates the key in the managed profile. The approach is the simplest to start with but is not recommended for broad rollout.